**Shape of the tools-list-changed notification in MCP 2026-07-28?**

*Need the exact JSON. Fields, and where the subscription ID goes.*

`ToolListChangedNotification` in the Model Context Protocol 2026-07-28 schema has three fields: `jsonrpc` set to `"2.0"`, `method` set to `"notifications/tools/list_changed"`, and an optional `params` of type `NotificationParams`. The subscription ID sits inside `params._meta`:

```json
{
  "jsonrpc": "2.0",
  "method": "notifications/tools/list_changed",
  "params": {
    "_meta": {
      "io.modelcontextprotocol/subscriptionId": "listen-1"
    }
  }
}
```

A server sends this optional message to say its list of tools has changed. Delivery happens only on a `subscriptions/listen` stream where the client requested it with the `toolsListChanged` filter field.